While reading startup logs for her company's Claude Code relay on Kubernetes, Olga, a cluster operator at an engineering consultancy, sees a warning that an internal address is reachable from the pod. The message suggests restricting outbound traffic, and she begins drafting a rule to block that address.

She should leave it open. Her Claude apps gateway runs on a Google Kubernetes Engine (GKE) cluster with Workload Identity, the feature through which pods inherit a Google service account's credentials. The pod must reach the metadata server at `169.254.169.254` to get those credentials, so an egress NetworkPolicy that blocks `169.254.169.254` must not be applied on such a cluster.

The gateway logs a boot warning that the metadata endpoint is reachable and suggests applying an egress NetworkPolicy. Under Workload Identity the warning is expected, because the pod needs the endpoint. Olga discards her blocking rule.